**The `limit` parameter of List Message Batches**

`limit` is an optional numeric query parameter on the Claude API's List Message Batches endpoint, `GET /v1/messages/batches`. It sets the number of items returned per page. When it is omitted, the default is `20`. The minimum value is `1` and the maximum is `1000`. This request asks for 100 batches per page:

```bash
curl "https://api.anthropic.com/v1/messages/batches?limit=100" \
    -H 'anthropic-version: 2026-10-21' \
    -H "Authorization: Bearer $ANTHROPIC_API_KEY"
```